**`forward_user_identity` and `429` failover**

`forward_user_identity: true` on a Claude apps gateway upstream (a proxy you run) changes how one response is handled. Ordinarily a `429` makes the gateway fail over to the next upstream. If the proxy answers `429` to a request that carried the developer's email, the developer receives that response as-is, so the proxy's per-user budget or rate limit holds. Requests forwarded without email headers are different: a `429` to one of them counts as upstream capacity and fails over. All other proxy responses follow the ordinary failover rules. Before v2.1.267 on the gateway server, every `429` failed over.